A nonprofit that runs community gardens gets plenty of likes on Threads, but its outreach coordinator, Mireille, is unsure whether anyone is really talking with the organization. Her board wants to know whether the account starts discussion or only gets glanced at.

In the Claude marketplace, the Threads Insights - Automations.app plugin includes `threads-conversation-quality`, a skill that assesses whether Threads generated meaningful conversation rather than passive views or likes. That matches the board's question, because view and like counts are the passive signals the skill sets apart from real exchange. Mireille adds the plugin, made by Automations.app, with "Add to Claude" on its listing, and turns to `threads-conversation-quality` for the assessment of whether the garden posts produced meaningful conversation.